Elena designs games and writes scripts in Claude Code, but she would rather not hand-write TypeScript. Partway through a session she thinks of a change she wants in how Claude Code behaves.

The change she has in mind would be a mod, a small TypeScript function that alters how Claude Code works. Anthropic introduced mods on October 1, 2026, with two ways to make one: write it yourself, or ask Claude Code to write it for you.

Elena takes the second route and asks Claude to create the mod. According to Anthropic, Claude can write the TypeScript, install the mod, and hot reload it in her session, so the mod takes effect in the session she already has open. Anthropic describes this as using Claude Code to mod Claude Code.